A developer adding a recipe helper to a .NET meal-planning app searches NuGet for a Claude client and sees similarly named results. She wants the official one, and she also wants to read its code.

The official Anthropic C# SDK is the NuGet package named `Anthropic`, listed at https://www.nuget.org/packages/Anthropic. Its GitHub repository is https://github.com/anthropics/anthropic-sdk-csharp. The library requires .NET Standard 2.0 or later and installs with one command:

```bash
dotnet add package Anthropic
```

The version number matters when identifying it. From version 10 on, `Anthropic` is the official SDK. Versions 3.X and below of that package name held the tryAGI community-built SDK, which has since moved to `tryAGI.Anthropic`. A project that needs to keep using the community client updates its package reference to that new name, while her new app takes `Anthropic` at version 10 or later.